**Q: I'm new to Skills in Claude. Is there something I have to switch on first, and where do Skills actually run?**

Yes, one setting comes first: "Create and edit files", which is also called "Code execution and file creation". It has to be enabled before you can use Skills.

Who controls it depends on your plan. Individual Free, Pro, Max, and Ultra accounts manage it themselves in Settings. On Enterprise plans, the admin controls it at the organization level through the code execution switch, and an Owner must also turn on Skills for the organization.

As for where they run, Skills execute in Claude's secure sandboxed computing environment. With the setting enabled, open your skills and add or remove them as needed.